Nkechi, a logistics analyst, has collected six typical requests her team sends to Claude about shipments. She now has to decide which files are worth bundling so the same groundwork isn't repeated.

This is Step 2 of the skill-creator guide, planning the reusable skill contents. The guide belongs to the plugin-dev plugin in anthropics/claude-plugins-official, and a skill is a package of instructions and resources for Claude. Each concrete example gets two passes:

1. Consider how to execute the example from scratch.
2. Identify which scripts, references and assets would help when running that workflow repeatedly.

Scripts are executable code, references are documentation loaded into context as needed, and assets are files used in Claude's output. Nkechi walks through all six requests this way. The result of the step is a list of reusable resources to include in the skill.